**The route line and its reach**

A route in a Claude Enterprise MCP tunnel is written as a single line, with the name on the left and the server on the right:

```yaml
docs: http://docs-mcp.example.corp:8080
```

Its effect is wider than one MCP endpoint. Every path served on `docs-mcp.example.corp` at port `8080` becomes exposed, both to Claude and to any process able to reach the tunnel's proxy.